A computer science student checked her Claude Code integrations before a group project and saw a cross and the word "Failed" in the output. She concluded the command was broken and was about to reinstall.

The command worked. `claude mcp list` shows a health status next to each MCP (Model Context Protocol) server that it lists, and each status describes that one server:

```bash
claude mcp list
```

Typical statuses include `✔ Connected`, `! Needs authentication`, and `✘ Failed to connect`. A failure status means Claude Code couldn't connect to the server on that line, not that the list command failed. In her output, two servers read `✔ Connected` and one read `✘ Failed to connect`, so only one server needed attention. She ran `claude mcp get <name>` with that server's name to see its details.